If a member of a Claude Enterprise organization still sees a connector that a custom role blocks, their role is worth checking. Anyone holding User, Admin, or Owner is shown all connectors the organization has enabled, limited by each connector's organization-wide tool policy. Admins and Owners keep that full view because they configure connectors. A custom role's connector permissions take effect only once the member's role is "Custom."